A developer inspecting a Claude 4 model's extended thinking output on May 22, 2025 would have seen two things by default: a summarized account of the thinking process, and an encrypted value holding the complete thinking. The Claude API delivered that encrypted full version inside the `thinking` block, in the field called `signature`.